**Where in the request does the effort level go?**

Since effort governs thinking depth on models such as Claude Opus 5.6, a developer might look for it among the `thinking` options. The Claude API keeps it elsewhere, in a separate object at the top level of the request. Five levels are available, in rising order: `low`, `medium`, `high`, `xhigh`, `max`. In a TypeScript call to `client.messages.create`, the chosen level is the `effort` key of `output_config`:

```typescript
output_config: { effort: "max" },
```